A parser for Security posture events needs to know which keys to look for. The record's identity and timing are in `id`, `type` and `created_at`. Two keys identify the organization, `organization_id` and `organization_uuid`, while `actor`, `control`, `action` and `status` describe the change. An object with these fields is an `org_security_control_attestation_updated` activity, and the Compliance API Activity Feed returns such activities as elements of its response's `data` array.